The home directory on Viktor's oceanography server is filling up with analysis output, and he wants future results on a larger disk. He picked the results folder when he first connected the server to Claude Science with remote control, the sandboxed HTTPS connection.

One command, run on the machine, changes the location:

```bash
~/.local/bin/claude update && ~/.local/bin/claude remote-control --only-plugins claude-science --config claude-science.work_folder=/path/to/folder
```

Viktor replaces `/path/to/folder` with his own path. If the machine is connected in an open terminal, he presses Ctrl+C there first. The folder must be new or empty, and it must sit outside his data folders. The command works only with the sandbox on.

Reports and exports stay in `~/claude-science`, and on Linux so do copies of finished files, so those items aren't covered by the results folder.